**Recovering when the switch to gateway mode is interrupted**

Installing the egress gateway for self-hosted Claude Managed Agents on Kubernetes can involve scaling the dispatcher to zero to remove earlier sandboxes, and the later `helm upgrade cma` is what starts it again. That upgrade, which applies `egress.mode: gateway`, may instead stop and report a conflict. Bring the dispatcher back by hand with `kubectl -n cma scale deployment cma-dispatcher --replicas=1`, then run the same upgrade once more. This remedy is for a conflict over `.spec.replicas`.